Arms 2 and 3 are the only parts of the three-arm protocol that execute the eval again. In this validation of a Claude API preserved-thinking migration (for models such as Claude Fable 5.2), Arm 2 runs the unfixed harness with `drop_block`, which drops `thinking` blocks invalidated by history edits, and Arm 3 runs the fixed harness with that setting. Arm 1 borrows the score the eval already recorded for today's harness. That borrowed number is a clean baseline only when the runs behind it received no 400s from the preserved-thinking check.